Omar, the systems administrator at an architecture studio, generated a custom configuration so the studio's Office assistant would use its own cloud. The file validated cleanly, yet the upload was refused with a message saying something with that identity was already there.

The exact message from Microsoft 365 Admin Center is "An add-in with this ID already exists". It appears because the template that Anthropic's `claude-for-msft-365-install` plugin builds the Claude Office add-in manifest from carries the ID of the marketplace install.

His fix is to open `manifest.xml` and replace the text inside the `<Id>` element with a fresh UUID, a newly generated unique identifier. He then re-validates the edited file before trying the upload again:

```bash
npx --yes office-addin-manifest validate manifest.xml
```